**Tunnel capacity in Claude Enterprise MCP tunnels**

Capacity is the maximum number of tunnel clients that one Claude Enterprise MCP tunnel accepts. A client turned away at that limit waits, and its log shows `relay authenticated` again and again. To clear the condition, stop a tunnel client you don't need and keep the count under the tunnel maximum. Helm installs can do this by setting a lower `gateway.replicaCount` in `values.yaml` and applying the change.